Suppose a company keeps one organization for internal work and another for serving customers, on Claude Platform on AWS or Claude Models on Google Cloud (Anthropic managed). It applies from the customer-serving organization. For the internal one, it asks its account team and leaves the Verification Portal, Anthropic's site for program applications, unopened there. This is how both organizations are handled for the beta Enterprise Frontier Safeguards (EFS) program.